**My laptop went offline and my `except anthropic.APIStatusError` block never printed anything. Why not?**

A lost connection is reported by a different exception. When the network fails during a Claude API call, the Anthropic Python SDK raises `anthropic.APIConnectionError`, and the right response is to check the internet connection. `anthropic.APIStatusError` is a separate case: it carries `e.status_code` and `e.message`, which you use to tell server errors from other API errors. Handle both, with the connection clause last:

```python
try:
    response = client.messages.create(...)
except anthropic.APIStatusError as e:
    print(f"API error ({e.status_code}): {e.message}")
except anthropic.APIConnectionError:
    print("Network error. Check internet connection.")
```